**`ant auth login --scope org:admin`**

The command `ant auth login --scope org:admin` produces an OAuth access token with the `org:admin` scope:

```bash
ant auth login --scope org:admin
```

That token is the kind of credential required by the Claude API's Delete Service Account Workspace Member endpoint, which removes a service account from a workspace. A workload identity federation (WIF) rule is the other way to obtain such a token. An Admin API key cannot substitute for either one on this endpoint.